**Q: Product Management plugin in Claude Cowork: which skill for interview notes, which for the roadmap? I assumed `/roadmap-update` handled both.**

They are two separate skills with separate jobs. `/synthesize-research` is the one for your interview notes: it synthesizes user research from interviews, surveys, and feedback into structured insights. `/roadmap-update` works on the plan itself, and you use it to update, create, or reprioritize your product roadmap. So if you are holding interview transcripts or survey responses, run `/synthesize-research`. If you want to change what is on the roadmap or its order, run `/roadmap-update`.